Single-call tasks, waits timed on the opening call of a task, and applications that rebuild their history are three cases where one Claude API latency feature has nothing to offer. That feature is the message thread, which works by sending only the new messages on calls that continue an append-only conversation. A fourth case is inconclusive: when prompts are short there is little upload to drop, so any difference is typically too small to detect.